Marta runs a small interior design studio, and her client contracts already go through Docusign. She has started using Claude for her office work and wonders whether the two can be brought together, and where she would go to set that up.

The place to look is the Claude marketplace, which lists a plugin called Docusign at claude.com/marketplace/plugins/docusign. Its tagline is "Intelligent, secure contract management by Docusign", which matches the job Marta has in mind: managing contracts. The listing also names the plugin's tools, among them `getEnvelopes`, `getAllAgreements` and `sendReminder`, so she can read what it covers before she decides.

To get it, Marta opens that page and selects the button labeled "Add to Claude". The button opens in a new tab.